The Kajabi connector is a listing in the Claude marketplace that links Claude to the Kajabi platform. Once it is added to Claude, Claude can manage a creator business directly inside Kajabi, working with that business's courses, emails, pages and offers. Its marketplace listing carries the tagline "Build and grow your Kajabi business with Claude."